**Sparing Claude a search for everyday tools**

Claude can call a tool without a prior search only if the definition is already in its context. For that reason, the 3–5 most frequently used tools in a Claude API catalog should load immediately, while the rest can wait to be discovered. The search entry, whether `tool_search_tool_regex_20251119` or `tool_search_tool_bm25_20251119`, must never be deferred either. In practice, both the frequent tools and the tool search tool are written without `defer_loading: true`. Tool search runs on Claude 4.5 and later models.